**`/simplify`, `/batch` and HTTP hooks in Claude Code 2.1.63**

`/simplify` and `/batch` are bundled slash commands that Anthropic added to Claude Code in version 2.1.63. The same release introduced HTTP hooks. Where a hook would otherwise run a shell command, an HTTP hook can POST JSON to a URL and receive JSON back.

```
/simplify
/batch
```